**Picking a report by what should count toward a cost code**

Should a tagged chat outside any claude.ai project raise its cost code's total? If yes, a $50 USD chat tagged `cost_code` = `CC-4410` joins a $200 USD project with the same tag, for $250 USD; that result comes from a Usage and Cost Analytics API report with chat and session tags, a beta for eligible Claude Enterprise organizations. If only project tags should count, `CC-4410` stays at $200 USD and the remainder appears with no value, which is what a report by project tag returns.